The research-synthesis skill belongs to the Design plugin in Anthropic's GitHub repository anthropics/knowledge-work-plugins, where it is defined in the file `design/skills/research-synthesis/SKILL.md`. Its job is to synthesize user research into themes, insights and recommendations. Given raw material such as interview transcripts or survey results, it distills the data into patterns, user segments and prioritized next steps.